**Q: I'm new to auto mode in Claude Code. One entry under Recently blocked says "This row can't be approved here". Why not, and how do I get the action to run?**

Auto mode routes Claude Code's tool calls through a classifier, and the **Recently blocked** tab of `/permissions` in the terminal normally lets you read a blocked action's command or input and approve it. When a row can't show all of its command or input, the tab doesn't allow approval, and the row reads `This row can't be approved here`.

The way forward is the conversation. If you intended the action, tell Claude so in your next message, and Claude may try it again.